**Good candidate metrics for autonomous monitoring**

PR cycle time, the rate of 5xx errors after a deploy, and the failure rate of CI tests are all examples of metrics that can have a stable rolling baseline. That property is what a service owner or platform engineer looks for when deciding what a Claude monitoring agent should respond to. Only one metric is selected at the start. Making this selection is the first step of the Stage 6: Maintain monitoring loop in Claude Academy's AI-native SDLC playbook.